A test engineer named Aiko learns that the Anthropic SDK for Python altered how its bundled network code classifies failed connections. Her worry is the opposite case: when a connection attempt really does run out of time, is it still called a timeout?

It is. The SDK vendors (keeps its own copy of) httpx-aiohttp, and the `AIOHTTP_EXC_MAP` table in that copy's `transport.py` converts aiohttp exceptions to httpx exceptions. There, `aiohttp.ConnectionTimeoutError` maps to `httpx.ConnectTimeout`. Upstream httpx-aiohttp has no entry for `aiohttp.ConnectionTimeoutError`; Anthropic PBC added it so that a connect timeout keeps the exception type that upstream gives it.

The entry accompanies a second edit, in which `aiohttp.ClientConnectionError` maps to `httpx.ConnectError` in place of upstream's `httpx.ConnectTimeout`. Together they keep real connect timeouts separate from connections that fail without timing out.